**Setting up a cloud task without leaving the terminal**

To get a daily pull request review running in the cloud from a Claude Code CLI session, describe it in plain words and let Claude ask for the details that the web dialog would collect. The result is stored in your account as a cloud scheduled task, a research preview feature. The command is `/schedule`, or its alias `/routines`:

```text
/schedule daily PR review at 9am
```

One-off work fits too, as in `/schedule clean up feature flag in one week`. Check Claude's answer: if it asks you to authenticate or reports that it can't reach your remote claude.ai account, no task exists yet.